Bypass permissions, the mode that tasks call Skip all approvals, changed in Claude Desktop v20.24353.0 (2027-01-05) for third-party (3P) deployments. In this mode, Claude's steps in the built-in browser and in Chrome from then on ran without Auto mode's check and mostly without asking. Deny rules and ask rules still apply. Setting `disableBypassPermissionsMode` to `true` turns the mode off.